**Why some memory history is older than 30 days**

A rarely edited memory in a Claude Managed Agents memory store, the beta feature for cross-session agent memory, might show history older than 30 days. The standard retention period is 30 days, counted from when each snapshot is written, but a live memory never loses its recent snapshots to age. When edits are far apart, those recent snapshots can be old ones. The snapshots are called memory versions, and each mutation creates one.